The next-steps decision tree is how the `termination-review` skill in Anthropic's employment-legal plugin (claude-for-legal repository) tells Claude to end a review. The tree follows `## Outputs` in the plugin's CLAUDE.md configuration file, and its options are customized to what the review just produced. Five default branches exist: draft the X, escalate, get more facts, watch and wait, and something else. The skill calls them "a starting point, not a lock-in" and adds, "The tree is the output; the lawyer picks."